No callback URL and no agent output ever arrives in the webhooks that the Linear × Claude Managed Agents bridge receives; what arrives is a signal with IDs. When someone @mentions the agent or assigns it an issue, Linear posts the issue context, `organizationId` and `agentSession.id`. When the session idles, Anthropic posts the session ID and nothing more. In the quickstart in anthropics/claude-quickstarts, Linear's call lands on `/linear-webhook` and Anthropic's lands on `/managed-agents/webhook`, both served by one bridge service.